An engineer at a legal-research company has a working set of tunnel settings from an earlier cluster and wants to copy them into a new Argo CD deployment. He has two questions: where the settings go, and whether anything in them needs changing.

For a Claude Enterprise MCP tunnel on Argo CD, the Helm chart's values go under `helm.valuesObject` inside the Application's `source` block.

One copied value needs attention. If the reused values contain `setup.skip: true`, he sets it to `false` for this install sync, and then he syncs. The value is likely to be present if the earlier install used the **Your own CA** option, since that option on Argo CD sets `setup.skip: true` after its first sync. If his new install uses that option too, he sets it back to `true` afterward and syncs again.